**Q: Just confirming: plain HTTP is okay for the Zoom Cobrowse SDK while I develop locally, but not once we go live?**

That's right. The Zoom Cobrowse SDK allows HTTP only for loopback or local development, and production must use HTTPS. The get-started guide in the Zoom plugin (anthropics/knowledge-work-plugins) states this rule in its common questions, and the same point appears in its advice for test problems: when a connection fails, check that HTTPS is being used, or that the page is on a loopback host if you are developing.